# Code review: the Level 3 evaluation cell in the Claude Cookbook RAG guide

Under review is the Python cell that tests summary indexing plus Claude re-ranking in the Claude Cookbook guide "Retrieval augmented generation" (July 2024).

```python
level_three_db = SummaryIndexedVectorDB("anthropic_docs_v3")
level_three_db.load_data("data/anthropic_summary_indexed_docs.json")

avg_precision, avg_recall, avg_mrr, f1, precisions, recalls, mrrs = evaluate_retrieval(
    retrieve_advanced, eval_data, level_three_db
)
e2e_accuracy, e2e_results = evaluate_end_to_end(answer_query_advanced, level_two_db, eval_data)
```

**Setup lines.** The database is named `anthropic_docs_v3` and is populated from `data/anthropic_summary_indexed_docs.json`. Both happen before any scoring.

**Separation of concerns.** Two functions answer two questions. `evaluate_retrieval` asks whether the right documents came back, and it returns seven values: average precision, average recall, average MRR (mean reciprocal rank), F1, and the per-question precisions, recalls and MRRs. `evaluate_end_to_end` asks whether the final answers were right, and it returns an accuracy figure with per-question results. Watch the argument order when copying these calls, because the first takes function, data, database and the second takes function, database, data.

**Database mismatch.** The retrieval test uses `level_three_db`, but the end-to-end test passes `level_two_db`, the database object from Level 2. The end-to-end call therefore depends on that earlier variable existing in the session. Anyone who wants both measurements taken on the same object should pass `level_three_db` in the last line.

**Run time.** Each question in the retrieval test triggers one Claude re-ranking call. In the recorded run, which used Claude 3 Haiku for generation and Claude 3.5 Sonnet as judge, the retrieval evaluation covered 100 questions at about one per second and printed running averages of precision, recall and MRR after every 10 items. The end-to-end test can be skipped to conserve tokens.